When an organization pays contracted rates, the Claude Code costs its developers see in `/usage`, in the status line, and in OpenTelemetry metrics will differ from the bill, because list price is the default basis for all of them. To bring those figures in line with the bill, an administrator enters the organization's rates in the `modelPricing` managed setting, available in Claude Code v2.1.242 or later. Doing so changes the numbers Claude Code reports and has no effect on Anthropic's charges.